After asking for an exhibition poster, a museum intern expects the planning document to be a sketch of where the title and dates go. He is puzzled to hear that it should read more like an artist's declaration.

That is the intent of the canvas-design skill in Anthropic's anthropics/skills repository, which guides Claude in making static visual art. It first calls for a design philosophy, meaning an aesthetic movement, and says explicitly that this is "not layouts or templates." The philosophy is meant to be interpreted through form, space, color and composition, through images, graphics, shapes and patterns, and with minimal text as a visual accent. The skill offers a comparison for its two steps: the first is like writing a manifesto for an art movement, and the next phase is making the artwork. The intern's planning document is the manifesto, and the poster follows from it.